# Letter to a new teammate: wiring up your first coordinator

Hi Dana,

Next week you will build a research coordinator on Claude Managed Agents, which is in beta. The SDK sets the `managed-agents-2026-04-01` header on `client.beta.agents.*` and `client.beta.sessions.*` calls, and multiagent needs no additional header. The coordinator is the agent that delegates, the roster is the list of agents it may delegate to, and each delegate runs in its own thread. Here is what I got wrong on my first attempt.

I passed the roster to `sessions.create()`, and then I tried listing the workers in `tools[]`. Both places are wrong. The roster belongs in `multiagent`, a top-level field on the agent itself.

Because the configuration lives on the agent, the sequence is fixed. Update the coordinator with its `multiagent` settings first, and only afterwards create a session that references that coordinator.

My next mistake was assuming the workers knew what the coordinator knew. All threads see the same filesystem, but each has its own conversation history and its own tools. When the user tells the coordinator to skip papers older than five years, a worker learns that only if the coordinator puts it in the delegated message or writes it to a file on disk.

Last, I tried to reuse another team's coordinator as one of my workers. The update failed with a validation error, because delegation goes one level deep and only the session's coordinator delegates. Any agent that has `multiagent` set is refused on a roster. The `multiagent` type it uses makes no difference, and disabling its workflows does not help either. A create request fails the same way an update does, so check each candidate worker for that field before you roster it.

Good luck,
Renée